**Q: We run Claude Managed Agents sandboxes on GKE and are adding an EKS cluster. Can I copy our `cma-sandboxes` settings file, change `platform` to `eks`, and go?**

Only after removing anything specific to GKE. On any other platform the chart refuses `gke.dns: cloudDns`, `gke.dns: nodeLocalCache`, a named `gke.sandboxAPIVersion` (`v1alpha1` or `v1beta1` in place of `auto`), and `egress.mode: fqdnGke`. Helm stops before sending anything to the cluster and names the setting to fix.

Two related checks apply on GKE. The chart refuses `gke.dns: nodeLocalCache` when `gke.kubeDnsUpstreamIP` is missing. It also refuses a `sandbox.warmPoolSize` above 0 with `platform: gke`, because GKE keeps no warm pool, so drop that value if you ever copy an EKS file the other way.